**Q: Which files get pasted into the login-bug prompt for Claude Code in Anthropic's "Scaling agentic coding across your organization"?**

The guide's content-rich debugging prompt example includes four items from its sample app. First is the login controller, `controllers/userController.js`, where a comment marks the failing line:

```javascript
// Generate JWT token - LINE 45 WHERE ERROR OCCURS
const token = jwt.sign(
  { userId: user.id, email: user.email },
  process.env.JWT_SECRET,
  { expiresIn: '24h' }
);
```

Next is the database configuration in `config/database.js`, which creates a `pg` pool. The current `.env` file follows, holding sample values such as `DB_PASSWORD=wrongpassword123`. The last item is the database schema for the users table, given as a `CREATE TABLE users` statement.